A command running in the Claude Code sandbox can be denied read access to the home directory and to the other roots that hold user files: `/Users`, `/home`, `/root`, `/Volumes`, `/mnt`, `/media`, `/run/media`, and `/srv`. That happens when sandboxing is on and `permissions.blockReadsOutsideWorkingDirectories` (v2.1.257 or later) is `true`, after which certain paths, such as the working directories, are re-opened. Sandboxed commands escape the block if the startup directory's path includes a glob character like `*`, `?`, or `[`, if `allowManagedReadPathsOnly` is set, or if filesystem isolation is off through `sandbox.filesystem.disabled`. Claude's file tools still refuse outside reads in all three situations.